# Worked example: exporting a shopping list as CSV from an MCP App

A shopping list MCP App renders in Claude and holds one item: two units of milk. The goal is to save it as a CSV file. In this TypeScript, `app` is an `App` from `@modelcontextprotocol/ext-apps`:

```ts
import { App } from "@modelcontextprotocol/ext-apps";

const app = new App({ name: "Shopping list", version: "1.0.0" });
await app.connect();
```

When the user clicks the export button, the handler makes this call:

```ts
const { isError } = await app.downloadFile(
  {
    contents: [
      {
        type: "resource",
        resource: {
          uri: "file:///shopping-list.csv",
          mimeType: "text/csv",
          text: "item,quantity\nmilk,2\n"
        }
      }
    ]
  },
  { timeout: 600_000 }
);
```

The first argument holds `contents`, here with a single `resource` item. The last path segment of its `uri` supplies the name of the saved file, so the file is called `shopping-list.csv`. For that reason a `uri` should finish with a name and an extension. The second argument sets `timeout` in milliseconds.

Nothing is downloaded yet. Claude shows the **Download file** dialog, which lists `shopping-list.csv`, and the download begins only after the user clicks **Download**. With several files in `contents`, the dialog would be titled **Download files**.

The call can end in three ways. With `isError` equal to `false`, Claude started the download. With `isError` equal to `true`, the app should tell the user that the download didn't finish. If the promise rejects, no result arrives, and the app has to catch the error to learn its cause.